After reading the cost estimate and script breakdown for her café's video, a marketing intern in Istanbul types "yapalım". Claude then generates an edited reference picture. Has she already agreed to turn that picture into video? Under the confirmation rules of the QuickDesign skill, kept in the anthropics/claude-plugins-community repository, she has not. When a user says "yapalım", "go" or "proceed" about the plan, those words approve the next concrete action, which is generating the edit. They do not approve the rendered output, which she had not seen when she answered.

Claude therefore still shows her the banana edit (the Nano Banana reference image) and waits for her visual approval before launching Seedance R2V, the reference-to-video step that the skill prices at about 400-600 credits.